**The economics of delegation in Claude Managed Agents**

A multiagent session in Claude Managed Agents (beta) lets one agent, the coordinator, hand work to other agents, its subagents. Each subagent runs in its own thread, an event stream with a separate conversation history. Whether this arrangement pays off depends on what one delegation costs.

The first cost is the briefing. Threads share the container's filesystem, but a subagent sees nothing of the coordinator's conversation. Whatever the coordinator has learned must be restated in the task: the paths to work on, the constraints to respect and the format of the report. The second cost is the round-trip. Spawning a subagent returns at once, without a result, and the report reaches the coordinator in a later turn.

Both costs are paid on every delegation. A small single-step task, such as renaming one function, is therefore a poor fit, because the briefing and the round-trip buy almost nothing.

Three kinds of work are good fits:

- **Parallel research across sources.** Several subagents each investigate one source at the same time.
- **Heavy reading.** A subagent works through a large body of material in its own context window and returns only its report, so the coordinator's context does not fill up.
- **Specialists.** Agents with narrow prompts and small tool sets replace a single agent that carries every tool.

At larger scale a different mechanism takes over. Reviewing hundreds of documents, cross-checking many sources or repeating the same step across many items is work for dynamic workflows, in which the coordinator starts a workflow run. A run handles work with many pieces better than a roster of individually spawned agents does.